Long blocks of text lose Sofia by the second paragraph. She is an architecture student who understands things once she has built or sketched them, and she tends to abandon structural theory when it gets hard. None of this has ever made it into her conversations with AI tools.

Claude Academy's AI Fluency for Students course has a self-reflection exercise with an area for exactly this, called learning style and challenges. It asks how the student learns best (visual, verbal, hands-on and so on), which aspects of learning are most challenging, where help or support is typically most needed, and what motivates the student to learn and persist through difficulties. Sofia answers these before engaging with AI. The answers go toward her personal learning context document, a reusable guide for future AI collaborations, shared with care for her own privacy and that of others.